Covering a long list of devices and screen sizes makes mobile testing the hardest part of the work for a two-person team, one Claude customer case study says. The answer was cloud mobile simulators running around the clock, linked to Claude Code via the Model Context Protocol (MCP). Claude Code handles a bug from cross-device reproduction through the fix, CI/CD checks with a Claude Code review, and confirmation ahead of shipping. The team using this setup builds Juno, a chronic illness health assistant.